Checking what is in `/mnt/session/outputs`, or which skills are present under `/workspace/skills`, needs no code for a Claude Managed Agents session. The same goes for seeing mounted files, repos, memory stores and the memory changes made in that session. Developers and Admins get all of this in the Console session viewer by toggling the Inspector panel with `d` and selecting the **Resources** tab.